The Claude Enterprise security center page, announced in beta on November 5, 2026, can be downloaded as a report to share with auditors and relevant stakeholders. The report marks which controls the page checked automatically and which ones an Owner confirmed. Anthropic states that the security center is "guidance based on Anthropic's recommendations, not a certification or a guarantee of compliance with any law or standard."